# How to Clear Thinking Blocks and Tool Results in One Request

The Claude API's context editing feature (beta) offers two server-side strategies. Thinking block clearing, `clear_thinking_20251015`, removes thinking blocks from earlier assistant turns. Tool result clearing, `clear_tool_uses_20250919`, removes old tool results. A single request can use both.

1. Call `client.beta.messages.create` in the Python SDK and pass the `context-management-2025-06-27` beta.
2. Put `clear_thinking_20251015` first in the `edits` array. This position is required whenever strategies are combined.
3. Add `clear_tool_uses_20250919` after it.

```python
client = anthropic.Anthropic()

response = client.beta.messages.create(
    model="claude-opus-5-6",
    max_tokens=16000,
    messages=[
        {"role": "user", "content": "Search for the latest developments in quantum error correction."}
    ],
    tools=[{"type": "web_search_20250305", "name": "web_search", "max_uses": 5}],
    betas=["context-management-2025-06-27"],
    context_management={
        "edits": [
            {
                "type": "clear_thinking_20251015",
                "keep": {"type": "thinking_turns", "value": 2},
            },
            {
                "type": "clear_tool_uses_20250919",
                "trigger": {"type": "input_tokens", "value": 50000},
                "keep": {"type": "tool_uses", "value": 5},
            },
        ]
    },
)
```

Here thinking is retained for 2 turns, tool result clearing begins above 50,000 input tokens, and the 5 newest tool uses stay.

4. Inspect `context_management.applied_edits` in the response. This array lists the edits that were applied, each with its strategy `type` and statistics. A thinking entry carries `cleared_thinking_turns` and `cleared_input_tokens`. A tool entry carries `cleared_tool_uses` and `cleared_input_tokens`.
5. If the request is streamed, look for the same array in the final `message_delta` event.